**"Not found" for an X-ray that a vet's assistant just saw**

A veterinary practice's agent pulls pet X-rays through the Files API using a key that its imaging partner, a different organization, supplied. The code runs in a `limited` cloud sandbox on Claude Managed Agents (beta, header `managed-agents-2026-04-01`). Downloads begin returning 404, and the developer starts hunting for a deleted file.

The sandbox restriction is a cause to check first. With another organization's key, file upload and download requests from that sandbox return 404, while other Files API requests return 403. These errors roll out in stages from December 14, 2026. A handler that treats only 403 as a restriction would misread the failed transfers as missing files.

Any Files API call that relies on the partner's key should move out of the sandbox.